**`workflow_run_phase_id` as a lookup key**

`workflow_run_phase_id` appears on `workflow_run.phase_started` and `workflow_run.phase_ended` in Claude Managed Agents (beta). It identifies a phase, a named stage of a workflow run (an execution of an agent-written program). Since neither event has the name, match the ID against `phases` in `workflow_run.created`. The end event adds `phase_started_id`, the `id` of the start event it closes.

| SDK | Phase ID | Start event ID |
| --- | --- | --- |
| Java | `workflowRunPhaseId` | `phaseStartedId` |
| PHP | `workflowRunPhaseID` | `phaseStartedID` |
| C#, Go | `WorkflowRunPhaseID` | `PhaseStartedID` |